A vault, which holds credentials that Claude Managed Agents (beta) sessions use, gives a Claude API key no exemption from cleanup. In the separate job that follows migrating calls out of a `limited` cloud sandbox, keys from the session's organization (the one that runs the session) and keys from trusted organizations (others whose credentials you have allowed in your sandboxes) should be removed. This holds whether or not the key is stored as a vault credential.